**Timeline: two choices of `updated_at.gte` and the call between them**

An incremental sync of Compliance API local sessions (Claude Enterprise sessions on users' machines) filters the list with `updated_at.gte`, which returns sessions whose last inference call is at or after the given time. New calls become queryable only after a short processing delay. The times below are invented.

| UTC time | Event |
| --- | --- |
| 09:59:40 | A Cowork session makes its final call. |
| 10:00:00 | Run 1 starts. The call is still indexing. |
| 10:02:00 | The call becomes queryable. |
| 11:00:00 | Run 2 starts. |

If run 2 sets the bound to 10:00:00, the 09:59:40 call falls below it. Every later bound is higher still, so the session never comes back, and no error reports the loss. Setting the bound a few minutes before run 1's start catches it:

```bash
curl --fail-with-body -sS -G \
  "https://api.anthropic.com/v1/compliance/apps/sessions/local" \
  -H "x-api-key: $ANTHROPIC_COMPLIANCE_ACCESS_KEY" \
  -H "anthropic-version: 2026-10-21" \
  --data-urlencode "updated_at.gte=2026-11-03T09:55:00Z"
```

Overlapping windows return some sessions twice. Collapse them on `id`, fetch their transcripts again, and collapse the messages on `id` as well. Do not include `created_at` in the matching key: it marks the earliest retained call and advances as older calls expire. Compare `id` as an opaque string, because its format might change without notice.

One more lag affects the list. There, `updated_at` is a lower bound, and it can briefly trail the truth for a session still active at a page boundary or at the upper end of a `created_at` window. Retrieving a session or its messages always reflects the exact latest retained call, which makes a periodic reconciliation pass over an older window more thorough than a wider overlap.